After a long stoppage, a plant controller asks Claude what it cost. Nobody has recorded an hourly rate for lost production, so she adds that a typical industry number would do.

The breakdown-diagnosis skill in Anthropic's Claude for Manufacturing plugin tells Claude not to supply one. With no rate on file, Claude says the rate is not set in either route and names both: `MFG_DOWNTIME_COST_PER_HOUR`, and the plant profile, which she can change by saying "update our downtime cost." It reports the downtime in minutes and hours.

No dollar-per-hour figure of any kind appears: not a typical one, not a range, and not an example of what not to use. The skill's reasoning is that "a benchmark named in order to reject it is still the number that gets used." Once a rate is set, Claude multiplies hours by it and shows an internal figure with its source.